The admin dashboard, which is the organization analytics view in claude.ai, shows Claude Cowork alongside Chat and Claude Code. Its coverage runs from active users to Cowork sessions. Data in the dashboard refreshes daily, which means that yesterday's data is available today. It is one of two channels for Claude Cowork usage data, the other being the Analytics API on the Enterprise plan.